Code already in production that registers MCP tunnel CA certificates with the `org:manage_tunnels` scope and the `mcp-tunnels-2026-05-19` beta header does not break right away. It goes on working for the length of the migration window. The endpoint it depends on, the Claude Admin API's `POST /v1/organizations/tunnels/{tunnel_id}/certificates` (Create Tunnel Certificate), is deprecated in favor of `/v1/tunnels` and will be taken away once that window closes.